**Feature flag off gives a 400 at session creation**

*Our template fills `async_tools` from a feature flag, and "off" renders as `null`. I thought null and absent were the same thing in JSON APIs, but Claude Managed Agents returns 400.*

They differ here. The Managed Agents (beta) API doesn't accept `"async_tools": null` when you create a session. Have the "off" branch either leave the field out or render this:

```json
"async_tools": {"type": "disabled"}
```

Both choices create a session without async tools. They also look alike afterward: the response has `{"type": "disabled"}` whether you omitted the field or sent that value.